**Worked example: deciding what to cite for a stopped machine**

This hypothetical case applies the rules of the breakdown-diagnosis skill in Anthropic's Claude for Manufacturing plugin.

*The notes.* The machine's latest close-out note, the text written when a work order is closed, reads "Spindle noise reported. Could not reproduce. Monitored." Because a CMMS (maintenance management system) offers stock phrases, the skill has Claude test for templates before citing it. The notes are grouped by exact text in code, the makes and models in each group are counted, and the grouping is printed, which keeps the cited set identical on every run over the same data. Suppose the export lacks a model column: the model is then taken from the asset name, and Claude says so.

The phrase turns up on five machines of three makes on the same day. It is shown with the label "same text on N assets — not specific to this machine" and is not cited as evidence for this asset. Had the same failure appeared on siblings of the same model, it would be cited as a fleet pattern.

*The sensor trace.* Suppose vibration jumped from one level to another before the stop. The skill's reference says a step change typically means something discrete happened: a part let go, a setting changed or a fixture moved. A steady climb would have pointed to progressive wear of a bearing, tool or belt. An excursion that recovered would have suggested an intermittent fault, the hardest kind to catch and the most valuable to have caught.

*The photos.* Claude checks them for damage, leaks, scoring, discolouration and wear patterns, for part numbers that shorten the repair, and for panel readings and fault codes. One is a blurry shot of a dark housing. The instruction is to describe what is visible and never assert a diagnosis from an unclear image.